**Our team is small and waiting on a second human for every little PR is slow. Can Claude Approvals relax the requirement when Claude thinks the code is fine?**

It can, and the Claude Approvals starter policy does this with an `override`, an alternative verdict that holds under a condition:

```yaml
    paths: ["**"]
    verdict: { claude: comments, seats: 2 }
    override:
      - { if: "claude/code_review = pass", verdict: { claude: approves, seats: 1 } }
```

The base verdict asks for two people while Claude comments. For as long as `claude/code_review` reads `pass`, the override lowers that to one person, who may be the author, and lets Claude approve.

One exception in the starter policy: its second rule covers files under any `.claude/` directory, and a change there still takes two people once the policy is enforced.